`--channels` is a Claude Code flag that began working with console authentication, meaning API key authentication, in version 2.1.128. One condition applies. Console organizations that use managed settings must enable it explicitly, which they do by setting the `channelsEnabled` key to `true`:

```
channelsEnabled: true
```